Superior planning and reasoning were the grounds on which the Claude Cookbook's chief of staff tutorial, published September 12, 2025, picked a model for its Python multi-agent example. The pick was Opus 5.5, whose identifier is `claude-opus-5-5`. The notebook stores that string once in `MODEL` and passes it to the options class of the Claude Agent SDK, imported with the client class from `claude_agent_sdk`.

```python
from claude_agent_sdk import ClaudeAgentOptions, ClaudeSDKClient

MODEL = "claude-opus-5-5"
options = ClaudeAgentOptions(model=MODEL)
```